# Every `save_tokens()` call in a Linked billing refresh

One way to understand Anthropic's Python sample for refreshing Linked billing OAuth tokens (Claude Platform OAuth is in beta) is to follow its writes. You implement `save_tokens(connection_id, tokens)` and its counterpart `load_tokens(connection_id)` against your secret store. Both handle this record:

```python
@dataclass
class ConnectionTokens:
    refresh_token: str = field(repr=False)
    access_token: str = field(repr=False)
    expires_at: int  # Unix seconds
    refresh_expires_at: int  # Unix seconds
    on_hold: bool = False
    hold_reason: str | None = None
```

`repr=False` hides the secrets when the record is printed.

1. **The hold.** Ahead of sending, the record is written with `on_hold=True` and `hold_reason="lost"`, marking the refresh token as possibly used. Should the process crash, later calls find the flag and raise `RefreshOnHoldError` without sending.
2. **The release.** The original record returns after a first request that never connected, or one refused in a way that keeps the token.
3. **The relabel.** A body with `"error": "invalid_grant"` is detected before the release for refusals can run. The write is `replace(held, hold_reason="invalid_grant")`, followed by `RefreshOnHoldError`.
4. **The new pair.** After a `200`, the fresh `access_token` and `refresh_token` are saved. Their expiries are the pre-request time plus `expires_in` and `refresh_token_expires_in`.

Only the fourth write is repeated:

```python
for attempt in range(5):
    try:
        save_tokens(connection_id, tokens)
        return tokens.access_token, tokens.expires_at
    except OSError:  # your secret store's error type
        if attempt < 4:
            time.sleep(2**attempt)
```

Substitute your store's exception for `OSError`. When all five attempts fail, the unsaved pair rides on the error as `new_tokens`, an attribute that is `None` for other causes. Save it, and never refresh again to recover.

All of this happens under the connection's `threading.Lock` from `connection_locks`. That lock covers one process, so replicas need a shared one.